**How a custom Claude Cowork plugin usually grows**

A team-built plugin in Claude Cowork usually starts small. Most teams begin with one skill, a single playbook, for their most repetitive task, and then add another. By the time the plugin has three or four skills and the connectors that matter, it is worth sharing with the team.